An interactive fiction game streams story text from Claude through the TypeScript SDK. Two code paths exist: one calls `client.messages.stream()` and the other sets `stream: true` on the request. When the developer cuts the network mid-paragraph, the paths throw different errors.

This is expected. In the TypeScript Claude SDK, the error for a connection that drops mid-stream depends on how the stream was started:

| Streaming style | What to catch |
| --- | --- |
| `client.messages.stream()` | `AnthropicError` |
| `stream: true` | The runtime's own error, such as `TypeError` |

A check for `APIError` won't handle either path, because that class leaves out dropped streams. It does catch an error event, which is an error the API sends inside the stream. The game needs the matching drop handler on each path. With `stream: true`, `TypeError` is one example, and the error comes from the runtime.